**`checkout`: branch, commit or default**

`checkout` is an optional key on a `github_repository` resource in a Claude Managed Agents session (beta, header `managed-agents-2026-04-01`). `{type: "commit", sha: "..."}` pins the repository to an exact commit, and `{type: "branch", name: "..."}` selects a branch. Leaving it out gives the repository's default branch.

```json
{
  "type": "github_repository",
  "url": "https://github.com/owner/repo",
  "authorization_token": "ghp_...",
  "checkout": { "type": "branch", "name": "main" }
}
```